Turn-scoped reminder system messages (beta, `clear_at: "next_user_message"`, header `mid-conversation-system-clear-at-2026-08-21`) have to stay in `messages` on later requests to Claude Fable 5.2. A harness appends them to ask the model for a progress update, and each one then forms part of the conversation history. Deleting a reminder or changing its wording counts as editing an earlier turn, and that edit invalidates the thinking blocks that come after it.